Kenji likes the status line that greets him in every new terminal. He has learned that it also lands ahead of the JSON from his Claude Code hook, a shell command that Claude Code runs at a specific lifecycle point. Unless a hook is async, output that doesn't start with `{` is read as plain text, so his hook's decision gets ignored. He was about to delete the greeting.

He can keep it by wrapping the profile's `echo` statements so they run only in interactive shells:

```bash
# In ~/.zshrc or ~/.bashrc
if [[ $- == *i* ]]; then
  echo "Shell ready"
fi
```

The `$-` variable contains the shell's flags, and `i` means interactive. Claude Code hooks run in non-interactive shells, so the `echo` is skipped for them, even where Git Bash or a `BASH_ENV` setting still sources the profile.